Rafael organizes a weekend hackathon where participants arrive with all kinds of AI coding agents. Each has cloned the ext-apps repository, and several ask him where the copied folder should go.

The folder is the `create-mcp-app` skill, instructions and resources that teach an agent to build MCP Apps, interactive UI applications for the Model Context Protocol (MCP). For a manual install, it goes into the agent's skills directory:

| Agent | macOS/Linux | Windows |
| - | - | - |
| VS Code, GitHub Copilot | `~/.copilot/skills/` | `%USERPROFILE%\.copilot\skills\` |
| Gemini CLI | `~/.gemini/skills/` | `%USERPROFILE%\.gemini\skills\` |
| Cline | `~/.cline/skills/` | `%USERPROFILE%\.cline\skills\` |
| Goose | `~/.config/goose/skills/` | `%USERPROFILE%\.config\goose\skills\` |
| Codex | `~/.codex/skills/` | `%USERPROFILE%\.codex\skills\` |
| Cursor | `~/.cursor/skills/` | `%USERPROFILE%\.cursor\skills\` |

The list is not comprehensive. Other agents may support skills in different locations, so a participant with an unlisted agent should check that agent's documentation.